**Why are workspace keys marked "legacy" on Claude Platform? What's different about them compared with the other kinds?**

The main difference is identity. A workspace key, made by setting **Linked account** to **Not linked**, acts as no one. It works in the workspace where it was created and stops working when that workspace is archived.

The other two types of Developer API key each have an owner. A personal key acts as you and stops working when you leave or are removed from the organization. A service account key acts as a service account and stops working when that account is archived. Because of that link, neither outlives the person or service account behind it. For any new integration with the Claude API, use a personal or service account key.